**What survives a contract markup in Word**

Numbering, defined terms, cross-references and styles stay intact when a contract is marked up this way, and the reviewer goes through the edits one at a time, accepting or rejecting each just as with a human markup. That is how the README of Anthropic's claude-for-legal repository describes the behavior of its contract-touching skills, which run in the Claude for Word sidebar and produce their output as tracked changes.